Control Chrome, an extension in the Claude plugin marketplace that lets Claude interact with the Google Chrome browser, lists ten tools. In the order shown on its listing, they are `open_url`, `get_current_tab`, `list_tabs`, `close_tab`, `switch_to_tab`, `reload_tab`, `go_back`, `go_forward`, `execute_javascript` and `get_page_content`. The extension enables tab management, navigation, page content reading and browser automation.